**Question:** My peaks are named things like `chr1:1000-2000`, which tells me nothing about biology. How do I get them into a shape where I can look up the nearest genes?

**Answer:** Parse the names into BED format and then annotate them with pybedtools or a similar tool. The PeakVI reference for single-cell ATAC-seq analysis, in the scvi-tools skill of Anthropic's Bio-Research plugin, defines a function for the parsing. It splits each name on ':' to separate the chromosome from the coordinates, splits the coordinates on '-' to get the start and end, and returns a pandas DataFrame with `chrom`, `start`, `end` and `peak` columns.

```python
import pandas as pd

def parse_peak_names(peak_names):
    """Parse peak names into bed format."""
    records = []
    for peak in peak_names:
        chrom, coords = peak.split(':')
        start, end = coords.split('-')
        records.append({
            'chrom': chrom,
            'start': int(start),
            'end': int(end),
            'peak': peak
        })
    return pd.DataFrame(records)

peak_bed = parse_peak_names(adata.var_names)
```